Every Friday, the IT lead at a hotel group skims what staff asked Claude that week and flags requests that broke house rules. By then the answers have long been delivered. She wants her own code to decide before anything happens.

Inference hooks on Claude Platform fit this goal, provided the company is a Claude Enterprise organization, because the feature is available to no one else. Her team would build an AI security server, which is an HTTPS service that Anthropic calls. For each governed request, Anthropic sends that server a signed `POST` containing the conversation transcript, and the server answers with a verdict of allow or deny. The direction of the call matters for the design: her service does not fetch conversations, it waits at an endpoint and responds when Anthropic contacts it.